The identity source of a Claude connector under Enterprise-managed auth (Team and Enterprise plans) determines who signs a member in to that connector. There are two choices, and each connector uses one of them. IdP-managed relies on the organization's identity provider to do the sign-in. Claude-issued, which is in beta, comes directly from Claude, which indicates to the connector which user is signed in.